The tres-ledger-link skill in the TRES Finance plugin for Claude Code ends with a handoff step. Claude is told to put the TRES Finance URL on its own line so it is easy to copy, and to say briefly which filters the link encodes and which org subdomain it used. The subdomain is the organization prefix in `https://<org-subdomain>.tres.finance/ledger`. Stating both lets the user sanity-check the link before forwarding it to a customer.